Every Monday, a sales operations analyst exports this quarter's numbers from a spreadsheet, pastes them into Claude, and then types out a recap of the email thread in which the targets were agreed. The following week she does it all again, because each new conversation begins with none of that context.

Claude's connectors remove this routine. A connector is a link between Claude and a tool that holds her work, such as a spreadsheet, an email thread or a project tracker. With the relevant tools connected, she can ask Claude about the real file or thread instead of pasting in a copy, and Claude works directly with her actual information. Connecting a tool usually takes a sign-in and a permissions check, and she can disconnect it at any time.